**From candidate behavior to a proficiency score**

Turning a simulated job task into an objective proficiency score takes two pieces: something that builds and launches the simulation, and something that judges what the candidate did in it. A backend handles the design and deployment of customizable simulations, while an assessment engine evaluates candidate behavior and produces the scores. These are the two core components of the platform built by Skillfully, a recruiting company that uses Claude, as described in an Anthropic case study.